**Q: Who is Meir Amiel, and why did Anthropic interview him?**

Meir Amiel is Salesforce's President and Chief Trust and Infrastructure Officer. He is responsible for the trust and infrastructure foundations that Salesforce customers rely on every day: availability, security, governance, and compliance. Anthropic published its interview with him on claude.com on December 18, 2026, in the Perspectives category, under the title "Salesforce's Meir Amiel on why safeguards belong in architecture." The conversation covered three things: what Salesforce needed from safeguards for frontier models, how automated review in Claude's Enterprise Frontier Safeguards will handle customer data, and the questions Amiel would ask any AI provider.